Two worries top the risk list at a small company that builds a knitting-pattern assistant. A Claude API key might slip into a public repository and run up charges, and an employee's Claude sign-in might be stolen and used by a stranger.

IP allowlisting, currently in beta, addresses both. It accepts covered requests only from specific IP ranges that the organization trusts. For the first worry, a leaked API key becomes much harder for an attacker to use, which can prevent data leaks and reduce the likelihood of being charged for abusive use. For the second, a Claude Enterprise organization has its own allowlist, which makes a stolen user sign-in much harder to use in the apps that it covers.

An admin or owner sets up the Claude Platform list, and an owner or primary owner sets up the Enterprise one. The allowlist doesn't limit how long a key lasts.